Creating a vault, adding credentials and rotating them are three vault operations in Claude Managed Agents; archiving is another. A vault holds the credentials that sessions use for MCP servers. In the Go SDK, archiving is called on `client.Beta.Vaults` with a context, the vault's ID and an empty params value:

```go
if _, err := client.Beta.Vaults.Archive(ctx, vault.ID, anthropic.BetaVaultArchiveParams{}); err != nil {
    panic(err)
}
```

The full method name is `client.Beta.Vaults.Archive`, and its params type is `anthropic.BetaVaultArchiveParams`.